Product surface is the term for the place where an Agent Skill runs: claude.ai, the Claude API or Claude Code. Each surface gives the Skill, which is a package of instructions, metadata and optional scripts or templates, a different runtime environment. Network access varies by setting on claude.ai, is absent on the Claude API and is full in Claude Code. Package rules differ too. The Claude API permits no installation during execution, while Claude Code discourages global installs and expects local ones. An author should plan each Skill to fit the constraints of the surface it targets.